**Three ways to group skill activity**

Skill activity in the beta Analytics API of the Claude API can be grouped along three dimensions. The strings are `"user_id"`, `"rbac_group_id"` and `"product"`, and together they make up the type `BetaAnalyticsSkillGroupBy`. The activity data itself is recorded per skill and for a given day, in an object named `BetaAnalyticsSkillActivity`.